MCP (Model Context Protocol) clients and servers with and without event support can coexist. A client lacking the feature simply never calls any `events/*` method, and a server lacking it rejects such a call with the Method not found error, code `-32601`. Connections on protocol revision `2025-11-25` or older fall outside the feature, because it has no definition there. These compatibility rules belong to SEP-3415, the Events extension created on 2026-10-05.